**Q: I'm new to this. I assumed the Lattice plugin in Claude has just one tool for employee updates. Have I got that wrong?**

There are three, not one. The Lattice plugin's listing on the Claude marketplace names these update tools:

- `list-updates-for-employee`
- `get-current-update-draft`
- `save-draft-update`

Two of the names mention a draft, and the word order differs between them: one ends in `update-draft`, the other in `draft-update`. The first tool uses the singular `employee`. Updates are one of the kinds of performance-management context that Lattice says its Lattice MCP connects into Claude, and the listing states that employees can submit updates without leaving the conversation. The tools themselves appear by name only.